Four of the 21 tools in one Claude marketplace plugin deal with artifacts, and they are named `get_artifact_details`, `get_artifact_content`, `search_artifact_text` and `search_artifacts`. The plugin offering this set is Within, which connects an AI assistant to a user's Within workspace to bring in an organization's processes and operational knowledge.